**Quick check before I paste: to redo access for a Google Cloud project after a failed refresh, I copy the number shown on the Linked accounts page, correct?**

That's the wrong value. When you click **Link account** in Anthropic's Verification Portal to grant access again for a Google Cloud project that is already linked, type the project ID. The number that the **Linked accounts** page lists for the project isn't what you enter.

This comes up when a refresh of the linked project returns "Couldn't verify access". Once the project ID is in, run the setup that the portal shows, click **I've granted access**, and click **Verify**. Your project remains linked in the meantime.